# Pull request: remove `reasoning_effort` from the Claude evaluation path

**What changed.** Our Python puzzle benchmark calls Claude through Anthropic's OpenAI SDK compatibility layer. It passed OpenAI's `reasoning_effort` to every model. The layer ignores that field, so it never influenced the Claude runs. This change deletes it and handles thinking per model.

```python
# client: OpenAI(base_url="https://api.anthropic.com/v1/", api_key=...)
prompt = [{"role": "user", "content": "Which switch controls the lamp?"}]

opus = client.chat.completions.create(
    model="claude-opus-5-6",
    messages=prompt,
)

sonnet = client.chat.completions.create(
    model="claude-sonnet-4-6",
    messages=prompt,
    extra_body={"thinking": {"type": "enabled", "budget_tokens": 2000}},
)
```

**Why the calls differ.** Claude 5 and later models, Claude Opus 5.6 among them, have thinking on by default, as does Claude Mythos Preview, so the `thinking` field is left out. Other models, such as Claude Sonnet 4.6, take `thinking` with type `enabled` and a `budget_tokens` value. Since the OpenAI SDK defines no parameter for it, the object is sent as an extra request body field through `extra_body`.

**Alternative rejected.** A reviewer proposed `{"type": "adaptive"}` as one setting for all models. The compatibility layer returns a 400 error for that value.

**Known gap.** The report's "reasoning trace" column stays blank for Claude, because responses from the layer do not include Claude's thinking. The native Claude API can return summarized thinking, so filling that column would mean moving these calls off the OpenAI SDK.